# Prompt Caching for Claude on Vertex AI: Core Concepts

Many applications built on Claude send the same material over and over. Prompt caching is the optimization feature aimed at that repetition. When content in a request is marked for caching, Claude processes it once and stores the result. The first request performs a *cache write*. A later request that carries exactly the same content performs a *cache read* and skips the processing step, so it costs less and returns sooner.

Cached work is temporary. The Claude Academy course "Claude with Google Cloud's Vertex AI" gives the cache a lifetime of 5 minutes, so the feature helps when the follow-up requests arrive while the stored result still exists.

A *cache breakpoint* is a spot in the request where content is marked for caching. One request may contain several breakpoints. The parts of a request are cached in a fixed sequence:

1. Tool schemas, the definitions of the tools Claude may call
2. The system prompt
3. The message history

Matching is strict. A cache entry serves a request only when the content is identical to what was stored. Altering one character in a tool schema's description, in the system prompt, or in any other cached content invalidates that entry. Claude then handles the edited text as entirely new content and writes a fresh cache entry for it. A corrected typo in a system prompt therefore has the same effect on that prompt's entry as a full rewrite: the next request writes it again instead of reading it.